**I'm fairly new to bonds, so bear with me. I think the ICE Data Services plugin for Claude can tell me about the bond itself, like when it matures, and isn't limited to showing trades. Have I got that right?**

You have. Besides querying trades, the ICE Data Services plugin in the Claude marketplace can look up bond reference data, meaning descriptive facts about a bond as opposed to records of its trading. The listing names two examples of this data: coupon details and maturity dates. It introduces them with the word "including," so they are examples and may not be the full set of fields. One of the plugin's six tools is named `ids_get_reference_data`.